The Post-hoc Analyzer, an agent in the skill-creator plugin that explains why one skill won a blind comparison, has four guidelines about judgment. It prioritizes by impact, asking which changes would most likely have changed the outcome. It considers causation, checking whether a skill weakness actually caused the worse output or was incidental. It thinks about generalization, meaning whether an improvement would help on other evals (test runs of the skill) too. It also stays objective, analyzing what happened without editorializing.